After a company merger, a developer copied the Claude API access rule of a product-description writer from one Microsoft tenant to another and updated every ID. The rule works in the first tenant and never lets a request through in the second. The copied rule checks the caller's client ID in `azp`, and the second tenant's decoded tokens show `ver` as `1.0`. In Workload Identity Federation (WIF), an Anthropic federation rule that matches on a claim missing from the token can never pass, whatever value it expects. Microsoft Entra v1.0 tokens put the client ID in `appid` and not in `azp`, so an `azp` match fails for them. The developer should read claim names from a decoded token before writing the rule; for v1.0 tokens, the client ID is found under `appid`, and the v1.0 setup applies.